A competitor-research agent moves between several sites and tabs. It grew from a prototype whose page-load handler returns only a line of text, and the developer wants to report which tab and URL are now open.

The browser use tool (`browser_toolset_20260801`) on the Claude API has a content block for this, `browser_state`. A real executor, the application code that drives the browser and produces results, adds it to the results of navigation and tab-management calls. A `navigate` result looks like this:

```json
{
  "type": "tool_result",
  "tool_use_id": "toolu_01NRLabsLyVHZPKxbKvkfSMn",
  "toolset_name": "browser",
  "content": [
    { "type": "text", "text": "Navigated to https://example.com/docs" },
    {
      "type": "browser_state",
      "tabs": [
        {
          "tab_id": "tab-1",
          "title": "Documentation",
          "url": "https://example.com/docs",
          "active": true
        }
      ]
    }
  ]
}
```

The tab entry shown gives the loaded tab's `tab_id`, `title`, `url` and `active` flag.